# HTTP hooks in Claude Code

A hook in Claude Code is a handler that runs automatically at a point in the session's lifecycle, such as before a tool call. Most hooks people write first are command hooks, which read their JSON input on stdin. An HTTP hook, declared with `"type": "http"`, delivers the same kind of input over the network. Claude Code makes a POST request to the address in the hook's `url` field, places the hook's JSON input in the request body, and labels it `Content-Type: application/json`. The service answers with a response body in the JSON output format that command hooks use. The two types share that format, but error handling for HTTP hooks differs from error handling for command hooks.

On top of the fields common to every hook, such as `timeout` and `statusMessage`, an HTTP hook has four of its own:

- `url` is required. When the Bash sandbox is on, the host in this URL has to be added to `sandbox.network.allowedDomains`.
- `headers` is optional and holds extra HTTP headers as key-value pairs.
- `allowedEnvVars` is an optional list of environment variable names.
- `onFailure` is optional and takes `"continue"` or `"block"`.

The `headers` and `allowedEnvVars` fields work as a pair. A header value may refer to an environment variable as `$VAR_NAME` or `${VAR_NAME}`, but Claude Code resolves the reference only if that name appears in `allowedEnvVars`. A reference to an unlisted variable is replaced with an empty string, so without the list no interpolation happens at all.

The `onFailure` field settles whether the action that triggered the hook goes ahead when the hook itself fails. It is available from Claude Code v2.1.295 onward.